**Q: What kinds of work did Anthropic suggest for Claude inside Microsoft's Researcher agent?**

Anthropic's announcement of September 24, 2025 gave three examples of in-depth work for Researcher, Microsoft's reasoning agent in Microsoft 365 Copilot, when it is powered by Claude Opus 4.1:

- building a detailed go-to-market strategy
- analyzing emerging product trends
- creating a comprehensive quarterly report

For tasks like these, the announcement said, users could now select their preferred model. Researcher handles complex, multistep research by reasoning over the web, trusted third-party data and a user's work content, such as emails, chats, meetings and files.